**Q: Agent SDK: want Claude limited to Read and Grep from the built-ins. Will that kill my custom tools too?**

It won't. In the Claude Agent SDK, the `tools` option sets which built-in tools are in Claude's context. With `tools: ["Read", "Grep"]`, only those two built-ins remain and every unlisted built-in, such as Bash, is removed. MCP tools are unaffected, and that includes custom tools, which run on the SDK's in-process MCP server. In TypeScript, with `weatherServer` being a server returned by `createSdkMcpServer()`:

```typescript
options: {
  tools: ["Read", "Grep"],
  mcpServers: { weather: weatherServer },
  allowedTools: ["mcp__weather__get_temperature"]
}
```

Here Claude has Read, Grep and the weather server's tools. The `tools` option governs availability only. Whether a call gets approved is a separate permission layer, which `allowedTools` handles.